An Azure workload asks for its Microsoft Entra token with the resource `api://<APP_ID>`, so it is tempting to paste that same string into Anthropic's configuration. For v2.0 tokens this is a mistake. The token that comes back carries `"aud": "<APP_ID>"`, the bare client ID GUID of the app registration that stands for the Claude API audience. Anthropic compares against that claim, so take the exact `aud` from a decoded token and use it as the federation rule's `audience`.